**`org:admin` and the three object types that produce an error**

`org:admin` is an OAuth scope that affects how the Anthropic Terraform provider handles certain objects deleted or archived outside Terraform. In general, the next plan warns that the object is gone and proposes to create it again. A federation profile or login that lacks `org:admin` gets an error instead when the object is a service account, a workspace service account, or a federation resource.